**Q: Where in a Claude prompt do I say how long the answer should be, or whether bullets are okay?**

Put that in the output format part of the prompt. Output format tells Claude what the reply looks like, such as its length and whether it can use Markdown, the syntax that produces bold text and lists. It answers the questions a new colleague would raise before writing: "How long should it be? Can it have bold text or a list?" Suppose a weather app on Claude Platform sends Claude's reply as a push notification that has to fit on a lock screen. The length limit belongs under output format. Write it as an instruction, and add the reason if Claude couldn't guess why the instruction is there.